**Minimal TypeScript Agent SDK example for Claude Platform on AWS?**

*Could someone show the smallest working script? My machine is already logged in to AWS.*

Assign the environment variables, then call `query`:

```typescript
import { query } from "@anthropic-ai/claude-agent-sdk";

process.env.CLAUDE_CODE_USE_ANTHROPIC_AWS = "1";
process.env.ANTHROPIC_AWS_WORKSPACE_ID = "wrkspc_01ABCDEFGHIJKLMN";
process.env.AWS_REGION = "us-east-1";

for await (const msg of query({ prompt: "What's in this repo?" })) {
  console.log(msg);
}
```

Swap the example workspace ID for your own. No credentials appear in the script because it depends on the ambient AWS credential chain (environment variables, `~/.aws/credentials`, IAM roles, SSO sessions) to sign requests with SigV4, AWS's request signing. If you'd prefer a workspace API key, assign `process.env.ANTHROPIC_AWS_API_KEY` in the same manner before the call.